The chief financial officer of a drug developer is preparing a board briefing on AI and worries that it will read either as hype or as a list of reasons to wait.

According to Anthropic's Enterprise AI Transformation Guide for Life Sciences, leaders need to understand both sides. On the opportunity side, the guide cites 20 to 30 percent gains in productivity and large reductions in documentation time. On the challenge side, it names four things: upfront investment, regulatory complexity, data integration hurdles, and the need to keep scientific judgment at the center of every result.

A briefing that follows the guide would set the productivity range and the documentation savings next to those four challenges, so that the board sees the cost and the difficulty together with the gain.